Stage 2 of the canva-creator skill, part of Anthropic's small-business plugin, is the asset inventory. It runs only on rows of the campaign's posting calendar whose `Path` column reads `Canva (social)`, and email rows skip it entirely. For each social row, the skill tells Claude to build a manifest comparing what the Canva template needs with what is already available. The stage ends when Claude shows the business owner the completed slot-by-slot table, with every slot resolved and every image's `asset.id` (the ID Canva returns for an uploaded image) confirmed. That review is the last stop before design generation calls go to Canva.